**Q: I saw something called Aurora in the Claude marketplace. Is it a way to let Claude edit my Consilio records?**

No, it doesn't edit anything. Aurora is a read-only connector, so Claude can look up and search Consilio data through it but cannot change that data. Its Claude marketplace listing sums up the purpose as "Search your Consilio matters, docs, and more."

The connector gives Claude access to a user's Consilio engagement data, document data and other data. In practice, that means asking Claude in conversation to find a matter, list the workspaces inside it, or search across documents. The marketplace page offers an "Add to Claude" link for adding Aurora.